Noor runs engineering for a small recruiting platform. During browser interviews, a candidate's picture should appear when their camera comes on and disappear when it goes off, and her team isn't sure what should trigger that.

Rendering in the Zoom Video SDK for Web is event-driven. The singleton hierarchy guide in the Zoom plugin, part of Anthropic's knowledge-work-plugins repository, shows a handler for `peer-video-state-change`, where `stream` comes from `client.getMediaStream()` after joining:

```javascript
client.on('peer-video-state-change', async (payload) => {
  const { action, userId } = payload;
  
  if (action === 'Start') {
    const element = await stream.attachVideo(userId, VideoQuality.Video_360P);
    container.appendChild(element);
  } else {
    await stream.detachVideo(userId);
  }
});
```

The handler reads `action` and `userId` from the payload. When `action` is `'Start'`, it awaits `attachVideo` at `VideoQuality.Video_360P` and appends the returned element to a container. Any other action leads to `detachVideo(userId)`.